**MCP server waits in Claude Code self-hosted sessions**

The MCP server waits are two short pauses that a Claude Code cloud session makes when it runs in a self-hosted environment, meaning on your own infrastructure through a runner process (public beta on Team and Enterprise plans). One pause happens at session startup and the other at the first turn. Each gives MCP servers that are still connecting a brief chance to finish. If a server misses its wait, the first turn begins without that server's tools. They become available later, and the operator doesn't need to do anything.